**Worked example: what "Apply them all" does in `data-consolidate`**

The `data-consolidate` skill in the Claude for Manufacturing plugin sorts records that fail to join into mismatch classes, and its approval gate reads "Propose the fix; never apply it silently." The following hypothetical conversation shows the rules at work.

Claude has joined the plant's data and presents one class with its rule, count and example rows, phrased as a correction: "37 records match if the `Rev 2` suffix is stripped; apply?" It also reports some duplicate keys and states that they have no automatic fix. The skill requires one or the other for every class, since a flagged mismatch with neither a proposal nor a stated reason is work handed back to the user, which the skill exists to stop. A further class has not yet been shown.

The user replies, "Apply them all." Under the rule "A yes covers what was shown," the skill directs three outcomes:

1. The `Rev 2` fix is applied, because the user has already read its rule, count and example rows in this conversation.
2. The unshown class is presented and asked about first, because a blanket yes never reaches a class nobody has read.
3. The duplicate keys stay untouched. No yes applies a class with no automatic fix, and the same holds for orphans and genuine one-sided records.

Claude's reply then lists each class it applied with its count and notes that the original values remain in the `_verbatim` columns, so the change can be undone. The approved rule is saved to the profile's `### Approved normalizations` list with the rule, both spellings, who said yes and the date, and the reply says so. Later runs apply only the rules on that list, which keeps an overnight rebuild from proposing the same fixes again.